**Reading groups out of a list of objects**

When groups sit inside a list of objects, the Claude apps gateway can read them from just the entries that match a query. That query is written in a small subset of JSONPath (RFC 9535), so not every JSONPath feature is available. The gateway setting for this arrived with Claude Code 2.1.331 and is named `oidc.groups_jsonpath`.